A head of IT at a logistics company is asked every Monday how many employees actually used Claude last week. She has been collecting answers by messaging team leads, and the numbers never agree.

If her company is on a Claude Enterprise plan, the Claude API's Get Activity Summaries endpoint, in the beta organization analytics API, answers this directly. A `GET` request to `/v1/organizations/analytics/summaries` returns organization-wide activity summaries for a date range, including daily, weekly and monthly active user counts.

Two conditions apply. The endpoint is available to organizations on a Claude Enterprise plan, and the API key must carry the `read:analytics` scope. She passes a `starting_date` as a UTC date in YYYY-MM-DD format and reads one summary per day from the `data` array. The figures typically trail by one day.